**Q: My understanding is that Anthropic pitched the Claude connectors directory as a fix for having to re-explain your work in every chat. Do I have that right?**

Yes, that was the rationale Anthropic gave on July 14, 2025, under the heading "Context changes everything." The company argued that most AI interactions start with the user explaining everything. It listed project details, deadlines, and tools as the things people end up describing over and over again, and it said of the experience, "It's like starting from scratch every time." The directory of connectors, which link Claude to a user's apps and tools, was presented as the response to that repetition, since a connected tool gives Claude access to the user's work context.